During testing, a sourdough-coaching app picked up a conversation after a 40-minute gap with only the new message. The developer now wants to count on that for every rest between folds, or find a setting that extends it.

Neither is possible. Message threads, a beta of the Claude Messages API (header `message-threads-2026-08-12`), are best-effort and short-lived. The API decides how long to keep a thread each time it stores a response, and developers can't set that time.

The number to plan around is 5 minutes after the last stored response. A longer time is possible, up to 1 hour, but it might differ from one response to the next and shouldn't be relied on. A thread might also end before 5 minutes pass. Every thread is deleted no more than 1 hour after its last use. The app should expect `thread_not_found` and replay the full conversation.